`server.registerResource` in the Model Context Protocol (MCP) TypeScript SDK v2 registers read-only data for clients. Its arguments are a name, a URI, metadata (`title`, `description`, `mimeType`) and an async handler that returns a `contents` array. With a fixed URI the handler's signature is `(uri, ctx)`. A `ResourceTemplate` such as `new ResourceTemplate("example://users/{userId}", { list: undefined })` can replace the URI, and the matched variables then arrive second: `async (uri, { userId }, ctx) => ...`. `apiRequest` is the example's upstream API helper.

```typescript
server.registerResource(
  "example-teams",
  "example://teams",
  { title: "Teams", description: "Every team in the Example workspace", mimeType: "application/json" },
  async (uri, ctx) => {
    const teams = await apiRequest<unknown>("teams", {}, ctx.mcpReq.signal);
    return { contents: [{ uri: uri.href, mimeType: "application/json", text: JSON.stringify(teams) }] };
  }
);
```